**Microsoft Entra ID sign-in and a persistent 401**

Microsoft Entra ID sign-in is renewed silently by the Claude for M365 add-in on third-party platform connections, and the add-in might no longer be able to do so. If a 401 error continues after the token, group, application assignment, and configuration checks find nothing wrong, log out. Then select Authorize access if it appears, and select Continue on the form for the connection type. Be aware that logging out deletes saved Outlook conversations.